**I'm an accountant with a roster of small-business clients. Is the QuickBooks plugin in Claude only for business owners, or is there something for my side of the work?**

Accountants can use it too. The Intuit QuickBooks plugin in Claude suits routine client work, like categorizing transactions and reconciling statements. It's available in the United States for all Claude plans on web and desktop.

There is also a separate plugin for Intuit Accountant Suite, which is in beta and available in the United States. To add that one, open Plugins at claude.ai/plugins and search for "Intuit Accountant Suite."